When a new developer needs Claude Code, an administrator adds them to the company's Identity Provider (IdP), and when a developer departs, the administrator removes them there. Those two actions are what onboarding and offboarding amount to in an organization that authenticates its developers through Anthropic's self-hosted control plane, the Claude apps gateway.